A payroll specialist at a web3 studio loaded 12 contractor wallets into TRES Finance and saw no comparison with the names already stored there. Her colleague, who loaded 300 the month before, remembers getting a breakdown of new versus changed entries.

Both experiences match the design of `tres-import-contacts`, a skill in the TRES Finance plugin for Claude Code. Its Step 4, checking existing contacts, applies only to imports of 50 or more rows. For those, Claude fetches the current address book to see which addresses already have labels, which helps the user understand what will be created and what will be updated. Imports under 50 rows skip the step and go straight to importing, because fetching the entire address book for a handful of contacts adds unnecessary delay.